Consider a tutoring app on the Claude API with three inputs: fixed teaching instructions, a lesson topic chosen once per session, and a hint that differs each turn. The instructions never vary, so they lead the prompt ahead of every `cache_control` breakpoint. The lesson topic follows that global prefix and gets cached for its session. The hint closes the prompt, past the final breakpoint. Sorting inputs this way is the stability classification step of designing for prompt caching.